**Entering provider settings in Configure Third-Party Inference…**

The **Configure Third-Party Inference…** window in Claude Desktop takes the provider, endpoint and credential values for Claude Desktop on third-party (3P), the app's third-party inference mode. The values come from an administrator or from the guide for an LLM gateway, Amazon Bedrock, Amazon Bedrock Mantle, Claude Platform on AWS, Google Cloud's Agent Platform, Claude Models on Google Cloud (Anthropic managed), Microsoft Foundry, or the Claude API. Click **Apply Changes**, then **Save & Restart**. The app relaunches, and its sign-in screen offers to start in Claude Desktop on 3P with that configuration.